The canva-creator skill in Anthropic's small-business plugin creates design candidates, the alternative versions of a post that the owner chooses among, in one of two ways depending on the Canva tier. On Enterprise it sends one autofill request per candidate, carrying the template ID and the field values:

```
POST /v1/autofills
```

On Pro/Teams it creates copies instead, and Claude describes the text and image edits that the owner then applies in Canva:

```
POST /v1/designs
```